A museum's audio-guide builder has long had a custom tool called `wait`, which holds the narration until visitors reach the next room. Once the developer adds Claude's wait tool so that slow jobs can finish in the background, the Messages API rejects the request with the 400 error `Tool names must be unique`.

No two entries in `tools` may share a name. The wait tool that goes with async tools is always named `wait`, so the custom tool is the one that has to change, for example to `pause_narration`.

The rename doesn't stop at the definition. Earlier calls to the custom tool in `messages` need the new name too. The same applies to any other clash: if two custom tools share a name, give each its own and update the earlier calls of whichever tool was renamed.